An MCP server that needs more than 30 seconds to start exceeds Claude Code's default startup timeout of 30000 milliseconds; raise it with the environment variable `MCP_TIMEOUT`. Running a tool on a server is timed separately, with a default of about 28 hours (100000000 milliseconds). Changing that execution limit calls for the other variable, `MCP_TOOL_TIMEOUT`.

```bash
export MCP_TIMEOUT="90000"
claude
```